**Choosing who a gateway spend cap applies to**

To cap a single developer on a Claude apps gateway, put their OIDC (OpenID Connect) `sub`, the identity provider's stable ID for that person, in `scope.user_id` and use the type `user`. For an identity provider group, put the group's name in `scope.rbac_group_id` with the type `rbac_group`. A default for the whole organization uses the type `organization`:

```json
{"scope": {"type": "organization"}, "amount": "50000", "period": "monthly"}
```

The field holding the type is `scope.type`. Anthropic's public `POST` takes only user scopes today; the gateway's own API takes all three.